`meetingNumber` and `role` are two values carried in the payload of a Zoom Meeting SDK signature. The Meeting SDK 5-Minute Preflight Runbook, which ships with the partner-built Zoom plugin in Anthropic's knowledge-work-plugins repository, tells developers to confirm that both match the join request. A signature whose payload holds a different meeting number or a different role from the one in the join request fails this check.